**Built-in membership level versus custom roles**

Whether someone is a `primary_owner`, `owner`, `admin`, `membership_admin`, `billing`, `developer`, `claude_code_user`, `managed`, or plain `user` of an organization is a built-in level, with nine possible values. Custom RBAC (role-based access control) role assignments, which the Claude Compliance API returns through List roles, form a separate axis. The built-in level applies to the organization being listed and is reported in the `organization_role` field of each List organization users record.